**Code review found no issues** is a title that the **Claude Code Review** check run can show on a GitHub pull request. When the title reads that way, Code Review, Claude's review feature for Team and Enterprise plans, posts a note on the pull request in place of findings. Since the review is done by AI and can miss problems, this outcome doesn't mean the code is error-free or secure.